Two engineers at a parcel-tracking firm profiled different Claude API features and drafted different test plans. One, with a chatty multi-turn agent, starts at the strongest candidate model. The other, with a one-shot address parser, wants to start at the weakest.

Both plans should share a first cell. In the staircase walk over model tier × effort, entry is always the highest cost-plausible new-generation tier at low effort, whatever the round-0 diagnostic found. That diagnostic, built from output-token share, turns per task and effort sensitivity, sets where repeats get spent and never where the walk enters.

The plans differ in budget allocation. An output-heavy, multi-turn, effort-sensitive agent gets its repeat runs near the top rows' low-effort cells. An input-heavy, single-shot, effort-flat parser enters at the same corner, is expected to step down quickly, and gets its repeats on the bottom rows.